**Writing a doc or viewing work across projects in Linear**

A doc for a Linear project or issue is written as Markdown in `content`, given a `title` and a `projectId` or `issueId`, and submitted through `documentCreate`. Existing project and team docs are retrieved as a list with `documents(filter, first)` or singly with `document(id)`. Groupings that span several projects are called initiatives, and Linear's GraphQL API exposes them as `initiatives(filter)` and `initiative(id)`. This is set out in the linear-api skill of Anthropic's claude-tag-plugins repository.

```graphql
documentCreate(input: {title, content, projectId | issueId})
initiatives(filter)
initiative(id)
```